**Email to a new teammate: the Python side of EFS storage**

Hi Wren,

You asked how our script tells Anthropic about storage for Enterprise Frontier Safeguards (EFS), the beta feature (Preview on Google Cloud) that keeps retained prompts and responses in our own bucket.

Credentials first, since a Console Admin API key can't save buckets or keys. Run `unset ANTHROPIC_API_KEY`, then `ant auth login --profile admin --admin`, then `export ANTHROPIC_AUTH_TOKEN=$(ant auth print-credentials --profile admin --access-token)`. A 401 later on calls for rerunning the `export`, because the token is short-lived.

```python
import anthropic

client = anthropic.Anthropic()

key = client.organization.external_keys.create(
    display_name="efs-google-cloud-us",
    provider_config={
        "type": "gcp",
        "key_name": "projects/KEY_PROJECT_ID/locations/LOCATION/keyRings/KEY_RING/cryptoKeys/KEY",
    },
)
print(key.id)

client.beta.organization.providers.google.projects.data_controls.update(
    "123456789012",
    cmek={"type": "enabled", "external_key_ids": {"us": key.id}},
    storage={
        "type": "enabled",
        "buckets": {
            "us": {
                "project_number": "BUCKET_PROJECT_NUMBER",
                "bucket_name": "YOUR_BUCKET_US",
            },
        },
    },
)
```

Three details are easy to get wrong. The namespaces differ: key registration is under `client.organization`, while `data_controls.update` and its counterpart `data_controls.retrieve` are under `client.beta.organization`. The project numbers have different meanings too: `"123456789012"` is the project that calls Claude, and `project_number` inside the `us` entry is the project holding that bucket, which you copy from Terraform's output along with the bucket name. Finally, order matters: grant the EFS key service access to the Cloud KMS key before you register it.

The registration returns an ID starting with `ekey_`. Save it. The customer-managed encryption key (`cmek`) settings map each region to a key ID, which is why it sits under `"us"`.

Ilse